**Q: Reviewing pull requests here. How do I spot Claude MCP connector code that still uses the old format?**

Look inside the `mcp_servers` entries. The deprecated version, `mcp-client-2025-04-04`, put tool settings directly in the Model Context Protocol (MCP) server definition, under `tool_configuration`:

```json
{
  "type": "url",
  "url": "https://mcp.example.com/sse",
  "name": "example-mcp",
  "authorization_token": "YOUR_TOKEN",
  "tool_configuration": {
    "enabled": true,
    "allowed_tools": ["tool1", "tool2"]
  }
}
```

A server object in this shape, or a request sending the `mcp-client-2025-04-04` beta header, should be migrated to `mcp-client-2025-11-20`. In the current format of this beta Messages API feature, tool settings sit in the request's `tools` array as MCPToolset objects, which have `"type": "mcp_toolset"`. The server definition no longer carries them.